**How much lower does the peak go?**

Kenji is planning a literature-review agent and wants a measured example before he changes how it handles long conversations. The feature in question is compaction on the Claude API, which replaces older turns with a summary once context passes a token trigger.

The Claude Cookbook context engineering tutorial (March 20, 2026) ran one research task both ways in Python. Without context management, the agent peaked at 335,279 tokens. With the beta flag `compact-2026-01-12` and this setting, it peaked at 169,164 tokens, with a single compaction event:

```python
context_management = {
    "edits": [
        {
            "type": "compact_20260112",
            "trigger": {"type": "input_tokens", "value": 180_000},
        }
    ]
}
```

The 180,000-token trigger was chosen to sit above the first batch of file reads (about 165K), so both runs matched until the second batch pushed context past it. These figures come from one demo task. Kenji can choose another trigger, down to the 50K minimum.